# Comparison: Privacy mode controls in Claude's Personal Finance on computer and phone

Personal Finance is a beta feature of Claude, and privacy mode is its setting for hiding balances. The controls sit in different places depending on the device.

## Web and desktop

On the web or desktop, the command is in the 3 dots menu. The user opens Personal Finance, opens that menu and selects Turn on privacy mode. Written out, the route is Personal Finance > 3 dots menu > Turn on privacy mode. Web and desktop share this route.

## iPhone and Android

Phones place the control under Settings. On both iPhone and Android, the route is Personal Finance > Settings > Privacy mode. The menu differs from the one used on a computer, and so does the label: the phone item reads Privacy mode, and the web and desktop item reads Turn on privacy mode.

## Where iPhone and Android differ from each other

The two phones share an activation path but differ in how balances are revealed. With privacy mode on, an iPhone shows the balances again once the user unlocks with Face ID or the passcode. An Android phone shows them again after an unlock by fingerprint or passcode.

## Summary by device

- Web or desktop users turn the setting on from the 3 dots menu.
- iPhone users turn it on in Settings and reveal balances with Face ID or a passcode.
- Android users turn it on in Settings and reveal balances with a fingerprint or a passcode.